**Am I right that I can read an activity's cancellation policy inside the Civitatis plugin for Claude, before I book anything?**

Yes, that is correct. In the Civitatis plugin from the Claude marketplace, which finds guided tours, day trips and activities, tapping into any activity opens its full details. The cancellation policy is one of four things shown there. The other three are real photos of the activity, a description, and ratings from travelers. So when a tour in the carousel of results catches your eye, tap it to see the photos, read what it involves, check the cancellation terms and look at how other travelers rated it.